**The method set of `client.Beta.Bedrock.Agents`**

`client.Beta.Bedrock.Agents`, a beta resource in the Anthropic Go SDK, offers five methods: `New`, `Get`, `Update`, `List` and `Archive`. A `Delete` method is not among them. `Archive` receives the context, the `agentID` string and a body of type `anthropic.BetaBedrockAgentArchiveParams`. It calls POST /v1/agents/{agent_id}/archive, and its response type is `*anthropic.BetaManagedAgentsBedrockAgent`.

```go
client.Beta.Bedrock.Agents.Archive(ctx context.Context, agentID string, body anthropic.BetaBedrockAgentArchiveParams) (*anthropic.BetaManagedAgentsBedrockAgent, error)
```